An auction house wants its lot-description writer on the newest Opus model, but the developer, Femi, plans a staged rollout: two files, then a folder, then the rest. He goes looking for command-line flags that limit an automated upgrade.

The `migrate` subcommand of the `claude-api` skill, an Agent Skill bundled with Claude Code, moves a codebase to a newer Claude model and takes its scope from ordinary words in the prompt. Femi names files, a directory or the whole project:

```text
/claude-api migrate apps/api.py and apps/worker.py to the latest Claude Opus model
/claude-api migrate everything under src/ to the latest Claude Opus model
/claude-api migrate this project to the latest Claude Opus model
```

The first prompt touches the two named files, the second one directory, and the third the full project. When a prompt leaves the scope unclear, the skill asks before editing.